**Q: Beginner question about the Claude Agent SDK: I see `prompt` on `query()`, but where do the agent's overall instructions go?**

They go in the system prompt option, which is named `systemPrompt` in TypeScript and `system_prompt` in Python. That option sets the agent's instructions. You place it in the options object that configures the session: `Options` for the TypeScript SDK, or `ClaudeAgentOptions` for the Python SDK.

The `prompt` argument is separate from the options object. It carries the request itself, such as "Summarize the open TODOs in this repo", while the options describe how the session is set up. Every field in the options object is optional, so you can start a session without setting `systemPrompt` / `system_prompt`.